**Does the MCP denylist expand variables the same way as the allowlist?**

I know how `${VAR}` works in Claude Code's `allowedMcpServers`, and I've been assuming `deniedMcpServers` is identical. Is it?

They share a starting point but differ in two ways, in Claude Code v2.1.219 or later. Both lists expand from the environment Claude Code started with plus `env` values from managed settings.

The first difference is a fallback. In a denylist entry, a variable that has no startup value and no `:-default` is filled from settings files outside the repository, such as user or managed settings. That fill can only widen what the entry matches.

The second concerns URL entries. If expansion changes the scheme, host, or path scope, a denylist entry keeps matching, whereas Claude Code ignores an allowlist entry in the same situation.